**Will the Access Transparency transparency log let me verify events from before the log existed?**

No. Only events recorded after your organization's transparency log is created are committed to it, so earlier events aren't in the log. The transparency log, which is in beta, is what makes Access Transparency events (Anthropic's records of human access to your covered content) tamper-evident. It is append-only and signed, and you can verify it independently of Anthropic's serving systems. Events recorded after the log's creation are committed to it in addition to arriving on your Compliance API Activity Feed, which remains the place where you receive them.